Value formats for self-hosted Claude Managed Agents settings are strict:

- **Integers** consist of digits alone. A sign, a leading zero, or an underscore isn't allowed.
- **Durations** pair a number with a unit, as in `30s`, `5m`, or `1h`.
- **Text** that looks like a number or a boolean needs quotes in the YAML settings file, as in `"0123"`.

Unquoted text of that kind might keep the server from starting, or Helm might change the value without reporting an error.